**I assumed the Claude Managed Agents event stream only carries the agent's output. Do the user's own actions appear there too?**

They do. The beta Stream Events endpoint, `GET /v1/sessions/{session_id}/events/stream`, includes user-side events alongside the agent's:

- `BetaManagedAgentsUserMessageEvent` is a user message in the session conversation.
- `BetaManagedAgentsUserInterruptEvent` is an interrupt that pauses agent execution and returns control to the user.
- `user.tool_confirmation` (`BetaManagedAgentsUserToolConfirmationEvent`) approves or denies a pending tool execution.
- `user.custom_tool_result` (`BetaManagedAgentsUserCustomToolResultEvent`) is sent by the client to provide the result of a custom tool execution.

A stream handler should expect these types and avoid treating every incoming event as something the agent produced.